Nadia maintains a mobile app and alternates between trivial edits and difficult concurrency bugs. Using Opus 4.7 in Claude Code, she sees some prompts answered right away while others get lengthy reasoning first, and she wants to know which setting governs that.

She is seeing adaptive reasoning, which Opus 4.7 and later always use. It makes thinking optional on every step, so Claude can answer routine prompts faster and save deeper thinking for the steps where it helps.

The reasoning Claude emits before its response is called extended thinking. On models that support adaptive reasoning, the main control over how much of it happens is the effort level. The separate thinking settings switch thinking on or off and decide how it displays. For more reasoning on a concurrency bug, Nadia runs `/effort` with a higher level name, such as `/effort xhigh`.